Searching the Model Context Protocol (MCP) repository history for how servers can show a logo, Ivo, a web developer, finds PR #417 and PR #862 and cannot tell which one to follow. He also needs artwork that suits a compact menu and a larger settings panel.

MCP proposal SEP-973 (created 2025-07-15, status Final) merges the changes from PR #417 and PR #862 into a single enhancement, so it is the place to read the accepted design. That design builds on prior work in web manifests and consolidates community feedback. It supports multiple icon sizes, such as `48x48`, `96x96`, or `any` for vector formats, to accommodate different client UI needs. Ivo can list several entries in the optional `icons` array, each with its own `sizes` value. For authoritative requirements he turns to the current MCP specification and its changelog.